A project manager has four changes queued for a multi-agent support system and asks what order to take them in, and what each result should be measured against. The worklist in the as-tool plan for the support-desk example in Anthropic's single-agent-loop-kit sets rules for this. Merges (joining two subagents) come first, then folds (turning a subagent into part of the main agent, such as a skill plus tools), then as-tool changes (calling a subagent as a tool). Inside each group the highest traffic goes first, and each change gets one line. Every variant, a named version such as `v1`, is compared with the last one that was kept. A reverted variant keeps its number and is skipped. Numbers are given out in the order the changes are actually made, so they are filled in as each change starts.